**Different headers for some requests only**

*We share one `AnthropicClient` across a C# service, but a few jobs need to target another workspace. I'm worried that changing headers will affect everyone else using the client. What's the clean way?*

Call `WithOptions`. In the Claude C# SDK it returns a copy of the client with the options you supply, and the original client is unchanged:

```csharp
var otherWorkspace = client.WithOptions(options => options with
{
    ExtraHeaders = new Dictionary<string, string> { ["anthropic-workspace-id"] = "wrkspc_other" },
});
```

`ExtraHeaders` is the set of headers a client sends on each of its requests. Jobs that call `otherWorkspace.Messages.Create` send `wrkspc_other`, while code that uses the shared `client` keeps sending whatever headers it was built with.